Discernment checks are the steps in Anthropic's curriculum that prompt learners to evaluate what Claude gave them. For Claude's Chat there is one per durability level. At Basic, ask whether the response is actually usable or needs another turn. At Middle, which includes thinking and effort, read the thinking and judge whether the reasoning holds or Claude just sounded confident. At Lasting, which includes Projects, ask whether your Project is feeding Claude the right context or just more context.